Halfway through a long Slack thread about a delayed product launch, Farah needs to know what was decided last month. She usually scrolls through old channels, copies messages into a separate AI window and pastes the result back for her team.

Claude Tag removes that detour by bringing Claude directly into Slack. There are two ways to reach it: chat with Claude in the AI assistant header from any channel or conversation, or tag Claude in a thread. Farah can tag Claude right in the launch thread and ask her question there. When Slack is connected to Claude, Claude searches the workspace's channels, direct messages and shared files to find the context needed for better responses and research, so that connection is what lets it draw on the earlier discussion.